A school office aide runs off a hundred worksheets each morning on a machine that prints only black and white. She wants to know whether the tiered handouts a teacher made with Claude will still make sense after copying.

The `k12-lesson-differentiation` skill, in the GitHub repository anthropics/k12-teacher-skills, plans for this. Its rendering file `claude-artifact.md` covers Design canvas pages, the US-Letter pages a teacher edits in Claude and exports as a PDF. It tells Claude that these pages will be printed in black and white and often photocopied. Color may appear on them, but nothing may depend on it. Every page's background must be plain white (#ffffff), and each page keeps a print margin. A worksheet built to these rules should read the same from the aide's copier even where its color drops out.